At the marketing agency where Devon works as an account lead, colleagues refer to each other by first names and to projects by shorthand. Devon has kept notes on who is who and what each project name means, and wonders whether a summary of his messages can make use of them.

It can if those notes live in a memory system. The digest skill of Anthropic's Enterprise Search plugin builds a digest, meaning a structured summary of recent activity across connected sources such as chat, email and a project tracker. The skill tells Claude that if the user has a memory system (CLAUDE.md), it should use it to decode people's names and project references.

The instruction is conditional: it applies when such a memory system exists. With his notes in CLAUDE.md, Devon gives Claude something to consult when a name or project reference turns up in the gathered activity.